The `tool_result` request in a Claude API tool use cycle with thinking has a fixed set of contents. A tool use cycle is the exchange in which Claude requests a tool and the application returns its output. Along with the `tool_result`, the request includes every block from the first turn: the tools configuration, the user message, the thinking block, the text response and the tool use request. The thinking block that accompanied the tool request has to be entire, unmodified and still carrying its signature.